About 50 states plus DC is the reach given for state money transmission licensing (MTLs), one item Claude is told to raise when reviewing a fintech launch. Alongside it sit bank-partner sponsorship requirements and "true lender" exposure, CFPB UDAAP and state UDAP, GLBA (NPI, Safeguards Rule, Reg P), FINRA in the case of brokerage, and Reg E / Reg Z where they apply. The list is the financial/fintech sector overlay of the launch-review skill in the product-legal plugin, part of Anthropic's claude-for-legal repository.